Claude connectors were available on all plans as of Anthropic's April 23, 2026 announcement, with mobile in beta at that time. A connector links an outside app to Claude so that Claude can access it on the user's behalf. Anthropic pointed readers to claude.ai/directory/connectors for the full list.